**Q: What's the oldest version of the Claude Enterprise MCP tunnel stack that Anthropic still supports? I'm planning upgrades and don't want the cutoff to move without warning.**

The minimum is Helm chart 3.0.0. For MCP tunnels in Claude Enterprise, Anthropic supports chart 3.0.0 and later, and it also supports the images that belong to those releases. In release 3.0.0, those are the proxy image `tunnel-gateway` at `v1.0.0` and the tunnel client image `tunnel-client` at `v0.4.9`.

The cutoff can rise, but Anthropic gives notice before it raises this minimum. To see where an install made with `helm` stands, run:

```bash
helm list -n mcp-tunnel
```

On Docker Compose, match the image digests in the deployment directory's `.env` file to a release.